**A common misreading: "App Attest is an API key for iPhones"**

Developers who meet App Attest on Claude Platform sometimes file it as a variety of API key. It is its own authentication method. Claude Platform presents four options to compare when deciding how a caller proves its identity to the Claude API: CLI sign-in, Workload Identity Federation, App Attest and API keys. App Attest and API keys are two separate entries on that list.

The credential shows the difference. An iOS or macOS app that uses App Attest ships no API key at all. Each installation uses Apple's App Attest service to prove that it is a genuine, unmodified build of the registered app, and Anthropic issues that device a short-lived access token. The token is scoped to the workspace that pays for the usage, lasts 1 hour, and can only send messages and count tokens. It identifies the app and says nothing about the person using it, so per-user logic stays in the app.

The route into App Attest is also specific. Apps adopt it through Claude for Foundation Models, a Swift package in beta that requires the OS 27 betas and whose APIs might change during the beta. The package requests the challenge, attests the device with `DCAppAttestService`, exchanges the attestation for a token and renews tokens as they expire.

Because the two methods are separate, one project can use both at different stages. App Attest needs a physical device with a Secure Enclave, so a developer working in the Simulator authenticates with an API key and uses App Attest on real hardware. App Attest is available only when the app sends its requests to the Claude API at `api.anthropic.com`.